**One admin tool, ported to several languages**

After a merger, a payments software vendor is rewriting its Python admin script for teams that use Go, Ruby and Java. The script flips Claude's access to a site from permitted to refused, and the Python field names don't carry over.

The script updates a domain entry, an allow or block rule in a Bundle, through the Claude Tag API (beta, Claude Enterprise organizations only). Switching an entry's `action` requires three `match` fields in the same request, or the API returns `400` with no error code. Some SDKs name them differently:

| API name | SDK names |
| --- | --- |
| `match` | `Match` (C#, Go), `request_match` (Rust) |
| `ports` | `Ports` (C#, Go) |
| `methods` | `Methods` (C#, Go), `http_methods` (Ruby) |
| `path_patterns` | `pathPatterns` (Java, PHP), `PathPatterns` (C#, Go) |

The Ruby port sends `http_methods`, the Java port sends `pathPatterns`, and the Go port capitalizes every name, including `Action`.